**Oops, I unlinked the wrong Sign in with Claude user. Is there a way to restore the link from my end?**

There isn't. In the Sign in with Claude beta, an unlink can't be undone. It ends the sign-in connection, which is the record of the lasting link between your app and the user's Claude account.

Getting linked again takes action from the user: they have to sign in and approve offline access, the permission that lets your app keep its access. That makes a new connection instead of reviving the one you ended. A sign-in without offline access won't repair things, because it makes no connection. Ask the affected user to go through your sign-in flow once more and approve offline access.